**Q: Could someone share wording for a Claude Tag prompt that keeps an eye on our alerting dashboard all day but only speaks up when there's something new?**

Paste this in the Slack channel that receives your alerts:

```text
@Claude every two hours, check the alerting dashboard against its last state. For anything new, post when it started, what changed around then, and what to look at first.
```

Set up as a routine, this is a standing watch. The first sentence schedules a check every two hours against the dashboard's last state. The second tells Claude Tag what to investigate and report for anything new. It posts only when something changed, not on every check. A Monitoring connection, such as Datadog, Sentry or PagerDuty, is required in the channel.